A platform engineer runs a multi-tenant service in which Model Context Protocol (MCP) servers spin up and shut down all day, while logins are handled by a central service owned by another team. Getting each backend to tell rejected clients where to authenticate has become a coordination burden.

MCP proposal SEP-985 (created 2025-07-16) was written for this kind of deployment. Its rationale: large-scale, dynamic, multi-tenant environments often separate a centralized authentication service from backend resource servers, which makes injecting `WWW-Authenticate` headers from the backends non-trivial. Requiring only the header would impose significant communication overhead between components, especially when hundreds or thousands of MCP instances are created and destroyed dynamically.

The proposal's alternative is discovery through a well-known URL: clients request `/.well-known/oauth-protected-resource` when the header is absent. Servers still SHOULD send the header. SEP-985 is Final and historical; the current MCP specification governs.